**Q: I was hoping to give /plugin-dev:create-plugin a one-line idea, walk away, and let Claude fill in the gaps with sensible guesses. That's how it works, right?**

No, the command is written to do the opposite. One of the core principles of `/plugin-dev:create-plugin`, from the plugin-dev toolkit for Claude Code, is to ask clarifying questions. Claude is told to identify all ambiguities about the plugin's purpose, triggering, scope and components, and to raise specific, concrete questions about them "rather than making assumptions". The instructions also say to wait for your answers before proceeding with implementation, so you should expect to stay at the keyboard and reply.